Errors that appeared a couple of weeks in led Elli Rader of Blank Metal to convert a Claude Cowork task into a Cowork project, a move she said Claude itself suggested. The project is the firm's scheduling automation. Its closing step depends on the team telling Claude which time the client picked. From there, by Rader's account, Claude confirms that slot, sends the client an invitation, attaches a Zoom line and removes every other calendar hold it had placed.